The `gates/` directory is where Stage 1 (Default Attack Surface Reduction) of the Claude Security plugin's attack-surface-analysis skill delivers its reachability gates, the changes that put unused default-reachable code out of an attacker's reach. Each gate arrives there as a patch file. Claude is told to give a concrete patch and not only advice, and the user's checkout is never edited.